Each Monday, an IT administrator at a university lab checks whether any researcher has asked for a higher Claude spending allowance. He would like a script that puts the newest asks at the top of his report, and he wonders whether he has to sort them himself.

He doesn't. In the Claude API, the list endpoint for spend limit increase requests returns them most recent first. A spend limit is a configured cap on metered spend, and an increase request asks for that cap to be raised. The call is:

```
GET /v1/organizations/spend_limit_increase_requests
```

Since the newest requests come at the start, his script can print the results in the order the Claude API returns them, and Friday's request appears above one submitted a month earlier.